Support conversations at a tour operator can run for dozens of turns: a family changes dates, drops one excursion, adds a traveler, then asks what they now owe. The developer building the chat agent on Claude Platform has to pick a model and is unsure whether one choice can be affordable, accurate and quick enough.

Model choice for customer support comes down to trade-offs among cost, accuracy and response time. Claude Opus 5.6 is the model to start with for a balance of all three. It also suits even the most complex support scenarios, those that require deep reasoning across long, multistep conversations, which describes the family's rebooking. If replies later need to be faster, the developer can lower the effort level first, and try Claude Haiku 5.5 if retrieval, tool use or long prompts still make them too slow.